**Three analysis skills in Agentforce ADLC compared**

Agentforce ADLC, a plugin in the Claude marketplace on claude.com, includes three skills that examine Agentforce agents. They differ in what they look at: one agent's declared design, one session, or behavior in production.

| Skill | Subject | What it provides |
|---|---|---|
| agentforce-architecture-analyze | One Agentforce agent | A declared architecture snapshot |
| agentforce-d360-analyze | One Agentforce session | A Data Cloud 360° view |
| agentforce-observe | Production agent behavior | Analysis, plus management of Agent Health Monitoring (AHM) alerts |

The first skill, agentforce-architecture-analyze, is about structure. Its snapshot takes in the agent's planner, topics, actions, flows, Apex, prompt templates and NGA plugins. It renders these as an architecture document that a person can read, accompanied by Mermaid output.

With agentforce-d360-analyze, the unit of study is a single session. The skill is intended to activate when a user names a particular Agentforce session by its session id, for example an Agent Session UUID (of the form `019d…`), and asks to trace, inspect, summarize or describe it.

The third, agentforce-observe, draws on session traces and Data Cloud to analyze how agents behave in production. Queries about STDM session data or Data Cloud trace records are among its triggers. Of the three, it is the one whose description includes managing AHM alerts.

Data Cloud appears in the descriptions of both agentforce-d360-analyze and agentforce-observe. The distinction is that the former is described as a view of a single, identified session.